**Prompt caching in the Claude API: the prefix and the marker**

Many applications send Claude the same long text on every call. A store's support app is a typical case: it attaches a returns policy of about 3,000 tokens to a customer question of about a dozen tokens, then sends the whole policy again for the next customer. Prompt caching in the Claude API lets the app reuse that repeated text. A request that reads it from the cache is quicker to process, and those tokens cost a fraction of the normal price.

You do not tell the API which text to store. You mark where caching stops. Everything from the start of the request up to and including the marked block is cached, and that cached text is called the *prefix*. When a later request begins with exactly the same prefix, the API reads it from the cache instead of processing it as new.

The marker is a field added to a block:

```python
"cache_control": {"type": "ephemeral"}
```

Although `ephemeral` is the only cache type, the `type` field must still be present.

Because the prefix always begins at the start of the request, the order of a request's parts determines what a marker covers. That order is fixed: tools come first, then the system prompt, then the messages. A marker placed on a document inside the messages therefore covers the system prompt as well, without a second marker.

The layout follows from this. Instructions and documents that go out with every request belong at the start, `cache_control` goes on the last block to be cached, and whatever varies, such as the customer's question, goes at the end, after the marker.